**Header details a hand-filled manifest can omit**

Because an engineer may describe design variants by hand, with no CAD tool involved, several header details cannot be mandatory in Anthropic's claude-for-manufacturing plugin. The model the variants derive from, the CAD backend in use, the result of the parametric check and the zoned time of generation can all be left null. In the plugin's variant manifest these are `base_model` (null when hand-authored), `cad_backend` (`fusion` or `none`), `parametric_check` and `generated_at`.

```yaml
base_model:
  document_ref: "fusion://Fairview/BracketUpper/v7"
  name: "Bracket, Upper, 4471"
  version: 7
cad_backend: fusion
```